Should a C# program branch on each block of a Claude response, or collect all blocks of one type? The Anthropic C# SDK allows both styles:

```csharp
// narrow a single block
if (block.TryPickThinking(out ThinkingBlock? t)) Console.WriteLine(t.Thinking);

// unwrap and filter the whole list
foreach (var text in response.Content.Select(b => b.Value).OfType<TextBlock>())
    Console.WriteLine(text.Text);
```

The first uses a `TryPick*` method. The second uses LINQ, with `.Value` yielding the variant object and `OfType<T>()` keeping one type. Either step is needed because each item is a union wrapper named `ContentBlock`.